**Letting Claude use every discovered skill in the Claude Agent SDK**

To make all discovered Agent Skills available to Claude in a Claude Agent SDK session, skip pattern matching. Entries like `*` or `docs:*` are wildcard forms, and `query()` refuses a list containing them (a check that began with Python Agent SDK 0.2.129 and TypeScript Agent SDK 0.3.221). A list works only with exact names, one per skill. For the full set, replace the list with the string `"all"` as the value of `skills`.

```typescript
// TypeScript
const options = {
  settingSources: ["user", "project"],
  skills: "all"
};
```